**HIPAA readiness among the Claude API's data arrangements**

HIPAA readiness is one of three data handling arrangements that Anthropic offers for the Claude API. Its two siblings are legacy zero data retention (Legacy ZDR) and Enterprise Frontier Safeguards (EFS ZDR), which is in beta. Coverage is listed per API feature in Anthropic's feature eligibility table. For data outside all three arrangements, Anthropic's standard policies apply, and they are published on privacy.claude.com as the commercial data retention policy and the consumer data retention policy.